Setting a workspace's overrides for an Anthropic rate-limit group requires a value for `rate_limit_id`. That value is the identifier of the organization's rate-limit entry, not the group's own identifier, `group.id`. An organization can rely on it staying stable, but another organization will have a different one. In the public beta Anthropic Terraform provider, it is the `id` attribute of an element of `items` in the `anthropic_rate_limits` data source.

```hcl
data "anthropic_rate_limits" "skills" {
  group_type = "skills"
}

output "entry_id_for_overrides" {
  value = data.anthropic_rate_limits.skills.items[0].id
}
```